Wei, a technical writer, has just connected a custom document conversion server to Claude Code. He assumes he now needs to memorize the exact name of its function and some special syntax before anything will happen.

An ordinary request is enough. Once an MCP (Model Context Protocol) server is connected, Claude in Claude Code can use the tools that the server provides, and it does so automatically when the request calls for them. With a server that holds a tool called `document_path_to_markdown`, asking Claude to convert a document file to markdown leads it to use that tool. In one demonstration, Claude Code ran `document_path_to_markdown` on a Word file named `mcp_docs.docx` and returned the content as markdown, including a table. Making a similar request is a quick way for Wei to test that his integration works.